Compliance API retrieval has two hard limits: it cannot return chat or file content that your claude.ai retention policy has already removed, and it cannot return content that has been deleted. Each limit has its own remedy. Where the eDiscovery horizon is longer than the retention policy, export chat and file content before the retention window expires. Where content must be retained after deletion, as under a legal hold, export chat, file, artifact and remote session content to your own archive as you ingest it.